Calibrated deferral describes what happens to a pruned cell in the model × effort cost walk, where a cell is one Claude model tier at one effort level. A cell whose projected cost does not come in under the incumbent's cost c* is set aside without being run, but it is not deleted from the search. If the cost projections recalibrate, the deferred cell is re-admitted.